**Q: What did Box find when it compared Claude Opus 5.5 with Opus 5, and why did it care about those particular measures?**

Box reported two results from its evaluations in a testimonial on Anthropic's Claude Platform page. Claude Opus 5.5 used a third of the tokens that Opus 5 did, and its answers were 40% less verbose without losing accuracy. Box explained that speed and cost are a top priority because its customers use Box AI on enormous amounts of content. It also said it expects the results "to matter a lot for teams running agents across their content in areas like financial services and the public sector." The figures are Box's own.